# Two Directions of Screen Sharing in the Zoom Video SDK for Web

The partner-built Zoom plugin in Anthropic's knowledge-work-plugins repository includes a screen-share guide for the Zoom Video SDK for Web. The guide divides screen sharing into two distinct operations. Sending means sharing your own screen to others, and it uses `startShareScreen`. Receiving means viewing a screen that someone else shares, and it uses either `startShareView` or `attachShareView`.

Both operations run on the media stream, which the app obtains from its client object. To send, the app also supplies a canvas or video element in which the share preview is rendered:

```javascript
const stream = client.getMediaStream();
const shareCanvas = document.getElementById('share-canvas');
await stream.startShareScreen(shareCanvas);
```

Receiving is driven by an event. The app listens to `client.on('active-share-change', ...)` to learn when someone starts or stops sharing. The payload holds two values: `state`, which is `'Active'` or `'Inactive'`, and `userId`, which identifies the sharer.

When the state is `'Active'`, the method that the guide recommends is the VideoPlayer-based one, available in SDK 2.2.10 and later. `attachShareView` returns a VideoPlayer element, and the app appends that element to a container on the page:

```javascript
const element = await stream.attachShareView(userId);
document.getElementById('share-container').appendChild(element);
```

The stream can also be asked about sharers directly. In the SDK, which is imported from `@zoom/videosdk`, `stream.getShareUserList()` returns who is currently sharing, and `stream.getActiveShareUserId()` returns the user ID of the active sharer.